# Answering server requests in the MCP Inspector TUI

An MCP server can send requests of its own to the client, and the TUI, the terminal interface of the MCP Inspector, is prepared to answer two kinds. It advertises the `sampling` capability, under which a server asks the client for a model message, and it advertises elicitation, under which a server asks the user for input, in both the `form` and `url` modes. When such a request arrives while a call is in flight, the TUI opens a full-screen dialog. Requests are presented one at a time.

The dialog takes one of three shapes.

**Sampling.** A `sampling/createMessage` request displays the messages, the system prompt and the token budget. Below them is a response form with fields for text, model and stop reason. Submitting that form approves the request.

**Form elicitation.** The schema that the server requested is rendered with the same form the TUI builds for a tool, including multi-select fields. Submitting the form accepts the elicitation.

**URL elicitation.** The dialog displays the server's message and a URL, and it responds to four keys. `o` opens the URL in the browser, which works for http and https addresses only. `Enter` reports the step as done, `d` declines, and `Esc` cancels.

`Esc` behaves more cautiously in the two dialogs that hold typed input. In a sampling or form dialog it opens a one-line prompt. At that prompt, `r` rejects a sampling request, while for an elicitation `d` declines and `c` cancels. Pressing any other key goes back to the form, and the text entered so far is still there.